**`Plugins.New` and `Plugins.List` in the Anthropic Go SDK (beta)**

`client.Beta.Organization.Plugins.New` creates an organization plugin. This beta method of the Anthropic Go SDK accepts a context and `anthropic.BetaOrganizationPluginNewParams`, sends POST /v1/organizations/plugins, and returns `*anthropic.BetaPlugin`. Its companion `client.Beta.Organization.Plugins.List` accepts a context and `anthropic.BetaOrganizationPluginListParams`, sends GET /v1/organizations/plugins, and returns `*pagination.PageCursor[anthropic.BetaPlugin]`. Neither method has a plugin ID among its arguments, and each also returns an error value.

```go
// newParams: anthropic.BetaOrganizationPluginNewParams
plugin, err := client.Beta.Organization.Plugins.New(ctx, newParams)

// listParams: anthropic.BetaOrganizationPluginListParams
page, err := client.Beta.Organization.Plugins.List(ctx, listParams)
```